**The `managed-agents-2026-04-01` beta header and `multiagent_20261001`**

`managed-agents-2026-04-01` is the beta header that the `multiagent_20261001` type needs in Claude Managed Agents on platforms other than Amazon Bedrock. That type is the value of an agent's `multiagent` field that supports a roster of subagents, an advisor and dynamic workflows. The SDK sets the header automatically on all `client.beta.agents.*` and `client.beta.sessions.*` calls, and multiagent use requires no additional header beyond it.